**`connector_request_blocks.set` and `.delete` (Anthropic Python SDK, beta)**

`client.beta.organization.connector_request_blocks.set(directory_connector_id)` sets a connector request block for an organization and returns a `BetaConnectorRequestBlock`. It calls POST /v1/organizations/connector_request_blocks/{directory_connector_id}. Its counterpart, `delete(directory_connector_id)`, removes the block with DELETE on the same path and returns a `BetaDeletedConnectorRequestBlock`. This beta resource of the Anthropic Python SDK has no `create` method, because `set` fills that role. In the snippet, `client` is the SDK client.

```python
block = client.beta.organization.connector_request_blocks.set(directory_connector_id)
deleted = client.beta.organization.connector_request_blocks.delete(directory_connector_id)
```